**Where Claude Cowork finds recap inputs and saves outputs**

Before asking Claude Cowork to recap ad performance, a user drags the needed files together: exports from the ad platforms, the brief for the campaign, and the deck from the previous period. After the run, the new analysis, the new deck and a link to the shared artifact appear in that same local location. This folder, once Cowork has been pointed at it, is called the working folder.